An engineer building a warehouse inventory agent wrote a helper that adds special headers only to the opening call of each job. The job then loops through many tool calls, and she wants running notes for the floor manager at every step.

Those notes are progress updates, which Claude writes between tool calls to say what it found and what comes next. Their display setting, `thinking.display` set to `"updates"`, is in beta on the Messages API. It requires the `thinking-display-updates-2026-08-18` beta with each request, so the helper has to attach it on every pass through the loop, including the calls that return tool results.

In the Python SDK, each `client.beta.messages.create` call to a supported model such as `claude-sonnet-5-6` carries both arguments:

```python
thinking={"type": "adaptive", "display": "updates"},
betas=["thinking-display-updates-2026-08-18"],
```